Keeping a particular secrets file or directory away from the commands Claude Code runs in its sandbox takes one object per location, such as `{ "path": "~/.pgpass", "mode": "deny" }`. The other mode, `"mask"`, accepts extra optional fields. Placement matters for it: a `mask` entry written in a project's `.claude/settings.json` or in `.claude/settings.local.json` gets dropped, although the setting itself may appear in any settings file. These objects go in an array that has no value by default, `sandbox.credentials.files`.